Marcus, an operations analyst, sometimes just needs to confirm a drafted message in Claude, sometimes wants a tool visible while he talks, and sometimes needs the whole screen for a dense chart.

Interactive connectors, which show live apps in Claude conversations, display in three ways. Inline cards are compact components embedded in the conversation, suited to quick summaries, confirmations and single actions like that message draft. The side panel keeps the connector open beside the chat, updating as he keeps chatting, and expands to full screen from its title bar. Fullscreen view suits complex work such as data visualizations, document editing or detailed project views, and the conversation input stays available.

Each connector's developer chooses which views to support. The side panel is rolling out on the web and in Claude Desktop to accounts with the new Claude experience and isn't on Claude Mobile yet.